**Fixing which configuration Claude Desktop uses on a device**

An administrator who wants to decide which configuration Claude Desktop follows deploys a machine-scoped profile. Doing so makes the app ignore whatever configuration users applied themselves, inference provider and remaining settings alike. Supply the inference provider keys or bootstrap keys in this profile, or configure the provider in the admin console instead. To keep a sign-in from switching the device to the admin console configuration of some other organization, the profile sets `forceLoginOrgUUID` to the ID of your Claude organization.